A marketing coordinator asks about a product launch date. The same announcement exists as a chat post, an email and a line in a planning document, mixed in with notes on pricing and packaging. She wants to know how that tangle is sorted before an answer is written. The knowledge-synthesis skill in Anthropic's enterprise-search plugin (knowledge-work-plugins repository) gives Claude a six-step workflow, and the first three steps do this sorting.

Step 1, Deduplicate, merges the same information from different sources, so the three copies of the announcement become one item. Step 2, Cluster, groups related results by theme or topic, which separates the launch date material from pricing and packaging. Step 3, Rank, orders the clusters and the items by relevance to the query, which for her question favors the launch date. The remaining steps, Assess confidence, Synthesize and Format, follow in that order.